**Recording which plugin version a command needs**

Which release changed the argument order, and which plugin version does this command need? A distributed Claude Code slash command can answer both in an HTML comment. The comment carries a `COMMAND VERSION:` line, a `COMPATIBILITY:` block with the required plugin version and a pointer to a file such as MIGRATION.md for breaking changes, and a `VERSION HISTORY:` list with entries like `v2.0.0: BREAKING: Changed argument order`. The marketplace-considerations reference of the command-development skill in the plugin-dev plugin recommends this comment.